**Q: Some of our earliest Claude for Government Compliance API events have no name or email for whoever did the action. I thought every audit event pointed to one of our people. Is data missing?**

Look at the `type` inside the event's `actor` object, which identifies who performed the action. It has one of two values:

- `user_actor` is a person acting through the product or the admin portal. When one of your own users acts, `actor.user_id` and `actor.email_address` name them.
- `anthropic_actor` is an action performed by Anthropic personnel or systems on your organization's behalf, such as initial provisioning. No individual identity is included.

If those early events show `anthropic_actor`, nothing is missing. The Compliance API leaves out individual identity for that actor type by design.